**How to start or refresh an investment thesis with `/thesis`**

This guide covers `/thesis`, a slash command in the equity-research vertical plugin of anthropics/financial-services, Anthropic's GitHub repository of agents, skills and data connectors for financial-services workflows. According to the repository's README, vertical plugins can be installed on their own.

1. **Check that the task fits.** The command's own description reads "Create or update an investment thesis". It therefore covers both a company with no thesis yet and a position whose thesis needs revising.

2. **Decide whether to name the company.** The command takes a company ticker as its argument, and its argument hint is "[company ticker]". The invocation has this shape, with the real ticker in place of the bracketed text:

   ```
   /thesis [company ticker]
   ```

   Claude is instructed to use the ticker whenever one is provided. Running `/thesis` with no ticker also works, because in that case the command tells Claude to ask the user which position to review.

3. **Know which skill is loaded.** Whether the thesis is new or existing, the command has Claude load the same skill, `thesis-tracker`. It is loaded either to create a new thesis or to update an existing one with new data points.

4. **Review the result.** The README says that the repository's agents do not make investment recommendations or execute transactions, and that every output is staged for human sign-off. It also makes users responsible for verifying outputs and for compliance with the laws and regulations that apply to their firm.

Anyone who wants to read the command's definition can find it in the repository at plugins/vertical-plugins/equity-research/commands/thesis.md.